Hold on to your old computer until your Claude Desktop data is fully moved to the new one. On Claude for Government, the old machine still has your data after the transfer, and the two computers aren't kept in sync. That is how the zip file export and import under **Settings > Import & export** works: it makes a copy.